An IT engineer at a logistics company has spent an afternoon in claude.ai's admin settings hunting for a switch. He wants a nightly job to label each project with its warehouse's cost code, and he assumes the capability has to be enabled first.

There is no such switch to find. The Admin API for project tags, which sets labels such as `cost_code` = `CC-4410` on claude.ai projects, is in beta, and eligible Claude Enterprise organizations have access with nothing to turn on. His company still needs a tag key, the category being reported on, which an organization owner creates on the tags page in claude.ai. With the key in place, the job can set a value through the Python SDK:

```python
client = anthropic.Anthropic()

project_tags = client.beta.organization.apps.projects.tags.update(
    "claude_proj_01KGp4eZNug9ri4kE35RSppq",
    tags={"cost_code": "CC-4410"},
)
```

The request changes only the tags that it names.